`limited = {}` is the networking value that restricts network access for an `anthropic_beta_environment`, the Managed Agents environment resource in Anthropic's beta Terraform provider. It sits under `cloud` and `networking` in the `config` argument:

```hcl
resource "anthropic_beta_environment" "ci" {
  name   = "ci-env"
  config = { cloud = { networking = { limited = {} } } }
}
```

Three options can be added: `allowed_hosts`, `allow_package_managers` and `allow_mcp_servers`. Leave each of them out unless the job running in the environment needs it.